**From the tool names, it looks like the ShipBob connector has log and timeline tools keyed on a shipment ID alone, without an order ID. Have I read that correctly?**

You have. Among the order tools in the ShipBob connector for Claude, logs and timelines each come in two forms: one named for an order ID plus a shipment ID, and one named for a shipment ID only. The six order tools are:

```
orders-get-shipping-method
orders-get-store-order-json-by-orderid
orders-get-logs-by-orderid-shipmentid
orders-get-logs-by-shipmentid
orders-get-timeline-by-orderid-shipmentid
orders-get-timeline-by-shipmentid
```

So `orders-get-logs-by-shipmentid` and `orders-get-timeline-by-shipmentid` are the shipment-only versions. The other two tools in the group are `orders-get-shipping-method` and `orders-get-store-order-json-by-orderid`.